A film festival's developer is happy with the screening-schedule agent she set up in the browser, and she now wants the same definition in the project's repository. Her plan is to go down the form and retype each setting as a request body, guessing at field names along the way.

Guessing is unnecessary. While a Claude Managed Agents agent is being configured in the Claude Console's visual builder, Console shows the equivalent API request. The request reflects the configuration she is working on, which covers the model, system prompt, MCP servers, tools and skills. When the setup satisfies her, she copies the request into her code.

Both pieces are in beta: the Console agent builder on every model, and Managed Agents on the Claude API and Claude Platform on AWS. Managed Agents requires the beta header `managed-agents-2026-04-01`.